**Five mistaken assumptions about the Claude Files API**

**"I can overwrite a file and keep its ID."** After upload, a file can be neither modified nor renamed. Changing the content means uploading a new file and deleting the old one, and later requests must use the new `file_id`.

**"Each workspace gets its own storage allowance."** The total is counted per organization, at 1 TB. A separate cap of 500 MB applies to each individual file.

**"An expired file is erased the moment it expires."** Expiration, shown in a file's `expires_at` timestamp, is a lifecycle feature and not a guaranteed-deletion control. At that time the content becomes unretrievable through the API and is released from the storage quota, yet it may be kept for a limited period for safety review before permanent deletion. To delete a file ahead of its scheduled expiration, call `DELETE /v1/files/{file_id}`.

**"File activity is always logged, so I can look it up later."** The Activity Feed of the Compliance API records file operations only while the organization has the Compliance API on, and anything done while it was off cannot be recovered later. When on, it captures `platform_file_uploaded`, `platform_file_content_downloaded` and `platform_file_deleted` for operations from the Claude Console, a CLI sign-in or a Developer API key. Listing files and retrieving metadata are never recorded there.

**"The Files API is a beta feature, so I need a header,"** or the opposite, **"my old beta header will break."** Neither is true. The API is out of beta and works with no beta header. Integrations that still send `files-api-2025-04-14` continue to work and to receive the beta response shapes; taking the header out, which is optional, switches them to the current shapes.